Listing an open, High-priority support ticket among the themes is not enough, because it also has to be added to the Disputes and tickets count. That instruction applies to tickets pulled from Zoho Desk, the optional support desk, and it comes from the review-reputation skill that Anthropic includes in its Small Business plugin.